"Give me a scriptwriter, a continuity specialist and a lettering helper, led by an editor," says the publisher of a webcomic. The tool will process one episode at a time, so the developer reasons that the machinery for large batches can be switched off.

In Claude Managed Agents (beta), that reasoning borrows an exception meant for another case. Disabling dynamic workflows, the runs suited to work with many pieces, applies to one agent that delegates a single question's reading to copies of itself. A team of helpers or specialists that the user asks for is a team, and it keeps workflows on even when it works on one item at a time.

The editor becomes the coordinator of a multiagent session with the specialists on its roster. Its `multiagent` block includes `"workflows": {"type": "enabled"}`, and its `system` prompt says when to start a workflow run.